**`fallbacks` and the Batches API**

The `fallbacks` parameter is a beta Claude API option that re-runs a request on a fallback model, server-side and inside the same call, after the requested model declines it on policy grounds. The Batches API rejects this parameter. A batch request therefore cannot use server-side refusal fallbacks, even for a model such as `claude-fable-5-2`, where including `fallbacks` is otherwise the recommended default.